One cause of an answered but unstored create request on a Claude API message thread lies in the summary block itself: its `encrypted_content` field has a value. A `compaction` block from threshold compaction (beta, `compact_20260112` edit) might arrive that way when the thread's requests also enable task budgets. You can keep task budgets and send the conversation without `thread`, or keep the thread and omit the `task-budgets-2026-03-13` beta header.